**How to enrich HubSpot leads that have no company, using the lead-triage skill**

The lead-triage skill in Anthropic's small-business plugin scores leads partly on company fit, which is how well a lead's company matches the owner's target industry and size. If no lead in a HubSpot portal is associated with a company, every lead gets 5 points for fit and the dimension separates nothing. When a lead-data connector is connected (Apollo or Clay, which the skill treats as peers), Claude follows these steps to fill the gap.

1. Collect the leads that have no associated company and do have a business email domain. Personal domains such as gmail, outlook, yahoo and icloud are skipped, since there is nothing to enrich.
2. State the count and ask the owner once, because enrichment is metered and every row spends credits. The skill's sample wording is: "32 leads have no company on file. Enriching them from their email domains costs roughly 32 credits in Clay. Go ahead?" Proceed only on a yes for this run.
3. Look up each domain. In Clay, call `find-and-enrich-company` and read industry and employee count, batching through `find-and-enrich-list-of-contacts` when the connector offers it for the whole set. In Apollo, call `apollo_organizations_enrich` and read `industry` and `estimated_num_employees`.
4. Score fit with the same table used for an associated company, and label those rows "fit from enrichment" in the caveats.
5. Never write the enriched fields back to the CRM from this skill. If the owner wants company records created, offer a `crm-autopilot` hygiene run afterward, behind its write gate.

On a no, or with no connector, the flat-score ladder applies. That ladder is the skill's fallback ordering for leads whose scores come out nearly identical.